A plant manager glances at a dashboard before a leadership call and sees "3 open". He is about to report that the site has only three defect cases outstanding.

The page he is reading is the Quality Register, the live quality dashboard of the Claude for Manufacturing plugin, and its first line is written to stop that mistake. The register always opens with this banner:

> *Tracks NCRs run through this plugin since [date of the oldest record]. Not your full quality library.*

NCRs are nonconformance reports. The register holds only those that went through the plugin's skills, so the plant may have other open cases elsewhere. The plugin's live-dashboard rules give the reason directly: a manager reading "3 open" will assume that is everything. The bracket is filled with the date of the oldest stored record, and the banner comes first on the page.